With Claude Managed Agents, which is in beta, Claude operates as an autonomous agent on a harness and infrastructure that come ready-made. Inside the fully managed environment, Claude can read files, run commands, browse the web and run code securely. Four pieces drop off the developer's build list: the agent loop, the sandbox, the tool execution layer and the runtime. A team that prefers to write its own loop with direct model access uses the Messages API instead.